Working access to `/dev/kvm` is not enough to run Cowork in the beta Claude desktop app for Linux. Certain desktop environments grant that device to whoever is logged in, yet Cowork, which runs longer agentic tasks in a virtual machine, needs a second device, `/dev/vhost-vsock`, and nobody outside one group can open it. That group is `kvm`. A user joins it by running `sudo usermod -aG kvm $USER`, and afterward logs out and logs in again.